Dmitri, a front-end contractor, dislikes tutorials that have him type a project file by file. He learns by pulling down existing code and changing it. He works in TypeScript and has never used the Claude Agent SDK.

Hello World is the project for him. It is a minimal TypeScript Agent SDK project, meant to be cloned by anyone who wants to begin from repository code. It sits in the `hello-world` directory of the `claude-agent-sdk-demos` repository:

```
https://github.com/anthropics/claude-agent-sdk-demos/tree/main/hello-world
```

Dmitri clones the repository and works from that directory. A Python-only colleague should note that Hello World is TypeScript; the Agent SDK quickstart is the minimal starting point that covers Python as well as TypeScript.